**Briefing: Asana in the Claude Marketplace**

*Subject.* A connector that joins Claude to Asana so that tasks, projects, and goals can be coordinated. It appears in the Claude marketplace on claude.com under the name Asana.

*Scope.* From within Claude, the connector reaches Asana's Work Graph. Through that access a user can search for, create, update, and track tasks, projects, and goals.

*Claims made by the listing.* The marketplace page presents the connector as a way to coordinate work across teams "while connecting AI insights to real deliverables." It also states that the connector complements an Asana workspace with 30+ tools for work management, used next to the team's existing workflows. The tool list printed on the same page names 15 tools.

*Portfolio and status tools.* Three of the listed names concern portfolios: `get_portfolio`, `get_portfolios` and `get_items_for_portfolio`. One concerns status, `get_status_overview`. All four begin with `get`.

*User and search tools.* Two names refer to users, `get_user` and `get_workspace_users`. A search tool called `search_objects` is listed as well.

*Point to keep straight.* The figure of 30+ comes from the listing's description, and 15 is the number of names in its tool list. The two numbers describe different things and should be quoted separately.